# Design note: what Claude Code does when a model-switch check can't finish

Changing models in Claude Code can involve an organization's managed settings, PreModelSwitch hooks (which approve, deny or ask to confirm a switch), and the user settings file. Several messages come from a check that couldn't be completed, and in each case Claude Code holds back.

**Unreadable managed settings.** A switch to the Default model is refused, not applied unchecked, when the organization's settings can't be read. The error says `Claude Code couldn't read your organization's managed settings to check which models they allow`. A restart is the first remedy, and a recurring failure goes to the administrator.

**A silent hook.** Missing the deadline blocks the switch with `PreModelSwitch hook <name> did not respond before its timeout`. Either fix the command that hangs or give that hook a larger `timeout`, then retry.

**A hook run with no verdict.** Ending undecided isn't approval. The reason reads `a PreModelSwitch hook failed before answering` or `PreModelSwitch hooks were cancelled (the control stream closed) before answering`, and `claude --debug` shows what went wrong before you switch again.

**Unknown managed hooks, before v2.1.323 only.** Those versions refuse when they can't determine which PreModelSwitch hooks the organization's managed plugins deliver, using the phrase `so organization-managed PreModelSwitch hooks could not be checked` after text that names what failed. Updating ends the refusal, but a failed plugin's hooks run only once you fix the plugin or your admin does. Launch `claude --debug`, switch models, and read the debug log.

**An unparseable settings file.** This case differs, because the switch itself applies. Only saving the default is skipped: when `~/.claude/settings.json` `isn't valid JSON`, Claude Code leaves it untouched so as not to overwrite content it can't read back. Fix the syntax and switch again.